**Confirmation rules in the Tines 3B connector**

The Tines 3B connector for Claude treats its tools differently depending on what they do to data. Read-only tools can run without per-call confirmation, according to the connector's Claude marketplace listing. Actions that change or delete data are flagged so that Claude asks the user first. The connector works directly in the user's Tines 3B tenant.